**`AssumeRoleWithWebIdentity` events from Claude Tag**

An `AssumeRoleWithWebIdentity` event in CloudTrail records Claude Tag signing in to a connected IAM role, and its identity provider names `identity.anthropic.com/agents`. Search the US East (N. Virginia) region or a multi-region trail, and give the event a few minutes to show up. Claude signs in at that region's STS endpoint, `sts.us-east-1.amazonaws.com`. Should it refuse the sign-in or fail to respond, Claude can retry at the global `sts.amazonaws.com`, so a single sign-in may be logged twice.